**Which branch do PRs target in anthropics/claude-tag-plugins, and what's the flow?**

Pull requests go against `main`. The process in the repository's CONTRIBUTING.md has four steps. First, fork the repo and create a branch from `main`. Second, make your changes in line with the contributing guidelines. Third, open a pull request against `main` and give it a clear description of what changed and why. Fourth, sign Anthropic's Contributor License Agreement (CLA) when the bot prompts you. That last step applies to first-time contributors only.